Learning that an agent did something risky leaves a team with two more questions: what shows that it happened, and what should change? On a self-hosted Claude Managed Agents server, the answers arrive together, because each flagged item describes the agent's action, presents the evidence, and recommends a fix. These items are the findings of risk detection, which makes the feature suitable when you want guidance on fixing a risk. Claude Haiku 5.5 performs the reviews and can flag a session by mistake.